Eight tools make up one Claude marketplace plugin for Rapid7 InsightVM vulnerability data. Four have names that refer to exports: `start_rapid7_export`, `check_rapid7_export_status`, `download_rapid7_export` and `list_rapid7_exports`. Two begin with `get_`, namely `get_rapid7_schema` and `get_rapid7_stats`. The remaining two are `load_rapid7_parquet` and `query_rapid7`. The plugin that provides this set of tools is Rapid7 Bulk Export, which loads vulnerability and asset data into a local DuckDB database for SQL analysis.